**Letting classifiers run on a commit from a fork**

To let Code Review or a custom classifier run for a commit on a fork's pull request, a person with write access vouches for that commit in Claude Approvals. This works outside observe mode, the mode whose check titles start with **(observe mode)**. The order matters: read what the contributor changed before you post anything. Next, copy the full SHA of the latest commit and add a comment whose only text is the rerun command and that SHA. Classifier runs that follow are billed.

```
@claude approvals rerun <full SHA of the latest commit>
```